To make sure that company-wide guidance reaches every team, a developer at a bicycle manufacturer has been copying the workspace's text for Claude into the top of each Slack channel's own text. Each edit means updating forty channels.

The copying is unnecessary. In the Claude Tag API (beta, Claude Enterprise organizations only), `instructions` doesn't follow a nearest-level-wins rule. The text of every level is joined, broadest first, with a blank line between: the organization's Slack defaults, then the workspace, then the channel. With a workspace text and a channel text set, the value that applies looks like this:

```
Use metric units.

This channel covers frame welding.
```

Each channel should store only its own part; the copied text would otherwise appear twice. When no level sets any instructions, the value is `null`.